**Maps and lists in `managed_settings.settings`**

In `managed_settings.settings`, the redacted attribute Claude Code v2.1.274 or later adds to `claude_code.managed_settings_resolved` OpenTelemetry events under `OTEL_LOG_MANAGED_SETTINGS=1`, the entry names of maps are exported as-is. That includes `env` variable names and plugin IDs. A list keeps its length, and each entry is redacted by the same rules as other values. A setting whose entries the schema doesn't type, such as `vimInsertModeRemaps`, is exported as a single `"[REDACTED]"`. `sandbox.ignoreViolations` is exported as a list of its path lists, without the command patterns.